**Q: A colleague told me OpenTelemetry tracing on the Claude Platform came out as a beta at first. True, or was it a full release from day one?**

Your colleague is correct. When Anthropic announced OpenTelemetry traces on the Claude Platform on October 14, 2026, the feature was available in public beta. That beta status applied to the agent observability feature described in the announcement, which lets developers send OpenTelemetry traces from Claude Managed Agents, the Messages API, and Anthropic SDKs to any OpenTelemetry tool and follow each step their agents take.